`go.dev`, `goproxy.io` and `proxy.golang.org` are examples of the Go module services and sites that stay restricted in a Claude Managed Agents (beta) environment with `limited` networking. They take only some `GET` and `HEAD` requests, and adding them to `allowed_hosts` leaves that limit in place. Within it, `proxy.golang.org` and `sum.golang.org` fully serve most modules whose host is a well-known public one, such as `github.com`, `golang.org` or `k8s.io`. Anthropic maintains the list of those module hosts, and `allowed_hosts` has no effect on its contents.